An IT administrator, Farid, wanted to deploy the Claude apps gateway, but his company's database server runs PostgreSQL 12 and an upgrade is months away. During a pilot he also started a sign-in by mistake and had a terminal sitting there, waiting.

Claude Code 2.1.290, released on October 5, 2026, addressed both problems. It lowered the gateway's minimum supported PostgreSQL version from 14 to 11, so Farid's version 12 server meets the minimum and the database upgrade is no longer a prerequisite.

The same release added a Deny button to the gateway's sign-in approval page. Pressing it ends the pending sign-in, and the terminal that was waiting stops within seconds. When Farid or one of his users reaches the approval page for a sign-in they do not want to complete, they click Deny.